A project manager named Oskar is tagged late into a Slack debate about a launch date. People proposed options, changed their minds and drifted into side questions. He has a meeting in ten minutes and needs two things only: what the group settled, and what nobody has resolved.

Claude Tag can pull both from that one thread. With Claude in the channel, Oskar posts this message in the thread:

```text
@Claude what got decided in this thread, and what's still open?
```

The prompt limits the work to a single thread and asks for decisions and open items, which gives the answer a shape he can check. Claude reads the thread history, posts progress there, and leaves the recap in the same thread. The result is a one-time summary of what was said, and it needs no connections beyond Slack history.